**I thought a saved conversation was just JSON that any of our credentials could resend. Has that changed with Claude Haiku 5.5?**

For the thinking blocks in it, yes. A thinking block is the content block that carries the model's reasoning, and those from Claude Haiku 5.5 work only in the account that produced them or in an account linked to that one.

So when you store Claude Haiku 5.5 conversations and replay them later, send each one through the account that generated it. A practical approach is to record the producing account alongside every saved conversation and route the replay accordingly. If an unrelated account sends the block, the API drops it before the model receives it, and the request succeeds without that reasoning.